Felix tallies token consumption for a contract-drafting tool. A helper agent made forty tool calls over several minutes, yet the token figure in its result looks far too small for that much work, and his weekly totals don't add up.

The figure is narrower than he assumed. In the TypeScript Agent SDK, the `Agent` tool returns a subagent's result as `AgentOutput`. On the `"completed"` variant, Claude Code fills `usage` and `totalTokens` from the subagent's final API request, not from the whole run. For the same reason, `usage.service_tier` is the service tier string that the API reported on that last request.

```typescript
import type { AgentOutput } from "@anthropic-ai/claude-agent-sdk/sdk-tools";

function finalRequest(out: AgentOutput) {
  if (out.status !== "completed") return;
  console.log(out.totalTokens, out.usage.output_tokens, out.usage.service_tier);
}
```

Felix should label these values "final request" and stop treating them as run totals. `service_tier` is typed `string | null`.